Each week a script at a bike-share operator reads organization activity and groups trace-destination changes by the path at the end of the collector address. Recent entries all fall into an empty group, although older ones still sort correctly.

The script reads the Activity Feed of the Claude Compliance API, and the cause is a change made on December 16, 2026. From then on, `platform_telemetry_destination_created` and `platform_telemetry_destination_updated` activities recorded only the scheme, host, and any port of each destination URL, for example:

```
https://collector.example.com
```

Activities recorded before the change keep the whole URL, which explains why the older rows still carry a path. The fix is to group by host and port, and to trim older entries down to scheme, host, and port so that both formats compare equally.